**`claude mcp add --web` and verified Anthropic Directory listings**

`claude mcp add --web` checks whether the address you give it matches a verified listing in the Anthropic Directory (claude.ai/directory), where reviewed connectors are listed. On a match, the command tells you to click Connect on claude.ai. The resulting connector, an MCP server on your claude.ai account, carries the listing's name and not the name you typed. This flow applies on Pro, Max, and Ultra plans with Claude Code v2.1.330 or later; Team and Enterprise plans follow a separate flow based on the organization's connectors.